**Checking what a new program component assumes**

Adding something to a program brings in assumptions that weren't part of its logic before. A youth mentoring team can see them by writing: "Redraw this with a family engagement component added alongside the mentoring. What new assumptions does that introduce, and does it change any of the existing arrows?" Sent in the chat where Claude drew the program's theory of change, this prompt returns an updated causal chain that includes the component, with new and existing assumptions shown together.